**Writing a typed Python wrapper for the event that starts an outcome in Claude Managed Agents. What should the type contain?**

Four fields. The event is `user.define_outcome`, which gives a session in the Managed Agents beta a task and the criteria it is graded on:

- `type`: the literal string `"user.define_outcome"`.
- `description`: a string holding the task the agent works toward.
- `rubric`: required, either `{"type": "text", "content": ...}` or `{"type": "file", "file_id": ...}`.
- `max_iterations`: an optional integer, default 3 and maximum 20.

A populated event looks like this, with `RUBRIC_MD` holding the Markdown criteria:

```python
{
    "type": "user.define_outcome",
    "description": "Build a DCF model for Costco in .xlsx",
    "rubric": {"type": "text", "content": RUBRIC_MD},
    "max_iterations": 5,
}
```

Make `rubric` mandatory in your type and let `max_iterations` be left out.